The head of recruiting at a logistics firm has noticed staff leaving and wants to know how the firm's numbers compare with other industries. He also wants to see whether rival firms are growing or shrinking and how they are organized.

The Aura plugin on the Claude marketplace addresses these questions. According to its listing, Aura enables users to do five things: search company databases, analyze employee headcount trends, track hiring and attrition rates, explore corporate structures, and benchmark workforce metrics across industries. Attrition means the loss of employees over time.

Each of the recruiter's questions maps to one of those stated abilities. Departures fall under hiring and attrition rates, growth or shrinkage under headcount trends, organization under corporate structures, and the comparison under cross-industry benchmarking. The Aura listing carries an "Add to Claude" link.